An invoice extraction service built on the Claude API looked slightly quicker after a prompt edit, then slower the next morning with no edit at all. Its developer wants to weigh many speed-ups on his eval, yet he cannot tell a real gain from ordinary wobble.

The measured latency search, the staged method for comparing many changes to a Claude workload on an eval, opens with a baseline run for this purpose. No candidate change takes part. The current setup runs alone, twice, side by side, over the same tasks. Whatever gap separates those two identical runs is the noise, and it is read both in seconds and in quality. He then writes his decision rules, such as the quality test and the test for a difference in seconds, with real numbers filled in.